Because the proof-writing steps that follow the rounds have a separate query budget, late-round queries are not to be spent on write-ups, polish, re-derivation or checks of results that leave the [GOAL] chain incomplete. Each one has to go after the goal, the missing step of the chain, or some question that would settle or strictly reduce either, and a result covering only part of the objects is no reduction. In the math-proof plugin's `/math-proof:siege` skill, this requirement on the judge is item (a) of the Escalation rule.